# Which Get Eligibility List request fits your platform?

Get Eligibility List is a beta endpoint that reads one version of an eligibility list, the organizations that Anthropic has determined meet a policy's definition. Only platforms that Anthropic has approved for this can call it. The host and the credentials depend on where you reach Claude.

**If you call the Claude API directly,** use `api.anthropic.com` with your API key as a bearer token:

```bash
curl https://api.anthropic.com/v1/user_profiles/eligibility_lists/$ELIGIBILITY_LIST_ID \
    -H 'anthropic-version: 2026-10-21' \
    -H 'anthropic-beta: platform-efs-attestation-2026-11-05' \
    -H "Authorization: Bearer $ANTHROPIC_API_KEY"
```

**If you use Claude Platform on AWS,** the host includes your region, curl signs the request with your AWS credentials, and two more headers carry the session token and the workspace ID:

```bash
curl https://aws-external-anthropic.$AWS_REGION.api.aws/v1/user_profiles/eligibility_lists/$ELIGIBILITY_LIST_ID \
    -H 'anthropic-version: 2026-10-21' \
    -H 'anthropic-beta: platform-efs-attestation-2026-11-05' \
    --aws-sigv4 "aws:amz:$AWS_REGION:aws-external-anthropic" \
    --user "$AWS_ACCESS_KEY_ID:$AWS_SECRET_ACCESS_KEY" \
    -H "x-amz-security-token: $AWS_SESSION_TOKEN" \
    -H "anthropic-workspace-id: $ANTHROPIC_AWS_WORKSPACE_ID"
```

**If you use Google Cloud (Anthropic managed),** your project goes into the URL, and the bearer token comes from `gcloud`:

```bash
curl https://claude.googleapis.com/v1/projects/$ANTHROPIC_GOOGLE_CLOUD_PROJECT/locations/global/claudeOrganization/invoke/v1/user_profiles/eligibility_lists/$ELIGIBILITY_LIST_ID \
    -H 'anthropic-version: 2026-10-21' \
    -H 'anthropic-beta: platform-efs-attestation-2026-11-05' \
    -H "Authorization: Bearer $(gcloud auth application-default print-access-token)"
```

All three URLs end in the same route, `/v1/user_profiles/eligibility_lists/` followed by the version ID. All three requests also send `anthropic-version: 2026-10-21` and `anthropic-beta: platform-efs-attestation-2026-11-05`. The endpoint treats `anthropic-version`, `anthropic-beta` and `anthropic-workspace-id` as optional headers, with `anthropic-beta` typed as an array of AnthropicBeta values. Of the three requests, only the one for Claude Platform on AWS includes `anthropic-workspace-id`, and it is also the only one with no bearer token.